# Troubleshooting MCP servers on self-hosted Claude Managed Agents

These entries cover agents that use MCP servers through a self-hosted Claude Managed Agents server. MCP servers are off after installation, so the entries assume that you have already set them up.

### The agent gets an error in place of a big tool result

**Cause:** The MCP tool result was over the 8 MiB limit. Your server refuses such a result, and the model reads an error instead.

**Fix:** Have the MCP tool return a result that stays within 8 MiB.

### Some MCP tools are missing from a session

**Cause:** A connection to an MCP server failed, and some failed MCP connections aren't retried on a self-hosted server.

**Fix:** You might need a new session to get the missing tools back, because waiting for a retry might not help.

### The agent had access and later lost it

**Cause:** The agent's OAuth token expired and couldn't be refreshed. Token refresh on a self-hosted server needs an allowed host.

**Fix:** Allow the host of the token endpoint, the address that issues refreshed tokens. Without that, the agent loses access when its token expires.

### The MCP server can't tell which agent is calling

**Cause:** The receiver needs something that it can verify about the caller.

**Fix:** Use agent tokens, an optional feature that only the self-hosted server has. A short-lived, signed token is sent with the agent's MCP calls, and the receiver can use it to verify which agent made the call.